Engagements, query details, variable details, surveys and transcripts are the five kinds of ZVA (Zoom Virtual Agent) data that can be fetched with one operation each. All five calls use the GET method, and their paths share a single prefix:

```
/virtual_agent/report/
```

The Zoom plugin for Claude, in its endpoint inventory, groups them under the Report tag of the Zoom Virtual Agent API.